**Why doesn't `~/plugins` work as a plugin path?**

*I've typed `~/` for my home folder for years, so I wrote `{ type: "local", path: "~/plugins" }` in my Claude Agent SDK options. The plugin never shows up. Surely the SDK understands a tilde?*

It doesn't. The Claude Agent SDK performs no tilde expansion on a plugin's `path`, so `~/plugins` won't be turned into a location under your home directory. Spell out the whole path instead. In TypeScript, `os.homedir()` does the job:

```typescript
import * as os from "node:os";
import * as path from "node:path";

plugins: [
  { type: "local", path: path.join(os.homedir(), "plugins") }
];
```

A literal absolute path like `"/home/user/plugins/my-plugin"` is also accepted. The mistake is easy to miss, because the SDK skips a plugin whose path doesn't exist and lets the session continue.